**Q: We allow any connector but want to ban one particular server. If I add its name to the block list, is that server shut out?**

Not reliably. In Claude for Government, the **Blocked connectors** list appears under the **Any connector** choice of **Member-added connectors** and starts empty. An entry by **Server name** matches the name someone gave the connector, not the server it actually reaches, so the same server under a different name would not match. The list blocks connectors in Claude Code. Entries made by server URL also apply to plugins' servers in Claude Desktop 2.16120.0 or later, which makes a URL entry the better fit when your target is the server itself.